Suppose a Slack channel wants a digest every day, or wants Claude to keep watch on the channel, and nobody wants to prompt for it each time. Claude Tag (Claude's second-generation Slack app) handles this with tasks that Claude runs by itself, either on a schedule or just once. The name for such a scheduled or run-once task is a routine.